**Test plan for a Python webhook handler that starts Managed Agents workers**

System under test: an async function that accepts a webhook's raw bytes and headers and, on the right event, starts a self-hosted worker for Claude Managed Agents (beta). `run_queued_work()` drains the work queue, and `inflight` is a set of running tasks.

```python
try:
    event = client.beta.webhooks.unwrap(raw.decode(), headers=headers)
except standardwebhooks.WebhookVerificationError:
    return {"error": "signature verification failed"}, 401
if event.data.type != "session.status_run_started":
    return {"status": "ignored"}, 200
task = asyncio.create_task(run_queued_work())
inflight.add(task)
task.add_done_callback(inflight.discard)
try:
    await asyncio.shield(task)
except asyncio.CancelledError:
    return {"status": "shutting down"}, 503
return {"status": "ok"}, 200
```

**Preconditions.** Install the SDK with the `anthropic[webhooks]` extra, which supplies the `standardwebhooks` module. Export `ANTHROPIC_WEBHOOK_SIGNING_KEY` (a `whsec_` value) on the host, since payload verification depends on it.

**Cases.**

1. *Invalid signature.* `unwrap` raises `standardwebhooks.WebhookVerificationError`. Expect 401 with the error body and no new task.
2. *Valid signature, different event.* `unwrap` returns the event, but `event.data.type` doesn't match. Expect 200 `{"status": "ignored"}`.
3. *Run started, work completes.* Expect 200 `{"status": "ok"}`, and confirm that the done callback discarded the task from `inflight`.
4. *Task canceled by the handler's `shutdown()` function.* Expect 503 `{"status": "shutting down"}`.
5. *Delivery dropped or timed out midway.* Cancel the handler coroutine and assert that the task keeps running. `asyncio.shield` exists for this case.

Cases 2 and 3 share a status code, so compare response bodies as well. Feed every case the raw body bytes and the request headers, because those two inputs are what `unwrap` consumes.